A system that tags claude.ai projects in a Claude Enterprise organization may read tag data, write it, and look up project IDs. Each activity maps to a scope on its Enterprise Admin API key. Sending `GET` requests to the beta project tag endpoints takes `read:project_tags`. Sending `POST` requests to them takes `write:project_tags`. Pulling project IDs out of the Analytics API additionally takes `read:analytics`, which matters only if you use that route.